Claude 3.5 Sonnet appeared in Anthropic's prompt caching announcement as "Our most intelligent model to date", with a 200K context window. Its listed prices, per million tokens (MTok), were $3 for input, $3.75 for a cache write, $0.30 for a cache read and $15 for output. Prompt caching is the feature that caches frequently used context between API calls.